# Briefing: Security-Focused PR Reviews with Claude Code Action

**Purpose.** Claude Code Action runs Claude Code on GitHub pull requests and issues. Among the ready-to-use workflows in its solutions guide (`docs/solutions.md` in `anthropics/claude-code-action`), Security-Focused PR Reviews is the one meant for deep security analysis of sensitive repositories.

**Trigger and permissions.** The job runs on `pull_request` with `types: [opened, synchronize]`. It holds `contents: read`, `pull-requests: write`, `security-events: write` and `id-token: write`. Adding `track_progress: true` is optional and provides visual progress tracking during the review.

**OWASP analysis.** Under the heading "OWASP Top 10 Analysis", the example prompt lists:

- SQL Injection vulnerabilities
- Cross-Site Scripting (XSS)
- Broken Authentication
- Sensitive Data Exposure
- XML External Entities (XXE)
- Broken Access Control
- Security Misconfiguration
- Cross-Site Request Forgery (CSRF)
- Using Components with Known Vulnerabilities
- Insufficient Logging & Monitoring

**Further checks.** A second list, "Additional Security Checks", adds five items: hardcoded secrets or credentials, insecure cryptographic practices, unsafe deserialization, Server-Side Request Forgery (SSRF), and race conditions or TOCTOU issues.

**Reporting.** Claude is told to rate severity on a five-value scale of CRITICAL, HIGH, MEDIUM, LOW or NONE, and to post detailed findings together with recommendations. The guide's expected output is a detailed security analysis with prioritized findings.

**Tools.** Three tools are allowed: one for inline comments, one for pull request comments through `gh pr comment`, and one for `gh pr diff`.

```yaml
claude_args: |
  --allowedTools "mcp__github_inline_comment__create_inline_comment,Bash(gh pr comment:*),Bash(gh pr diff:*)"
```